**`sudo` and SSH remote session setup**

`sudo` is not required to install or start the host components of an SSH remote session in Claude Desktop on third-party (3P), when the host runs Linux or macOS. Those components are the remote server and the Claude Code engine, which let a Code session run on a machine reached over SSH. They run as the SSH user, so that user's rights and `sudo` rules still deserve a review. SSH remote sessions need Claude Desktop 1.40609.0 or later.